A freelance developer on a tight budget heard about an Anthropic day in London for independents and asked two things: what a ticket cost, and how people got in. For Code with Claude London: Extended, dated 20 May 2026, in-person attendance was free.

Cost was not the barrier, but room was. Anthropic stated that space was limited. Because of the demand for in-person attendance at Code with Claude, the main event, invites to Code with Claude: Extended were made to existing applicants. The route to a seat thus ran through an application already submitted, so the freelancer's chances depended on whether he was among the people who had applied.